To read its deposits, ledger transactions and invoices from Claude, or to export its data for reporting, a nonprofit can use the Chariot plugin from the Claude marketplace. Managing the custom properties and policies that automate the organization's donation pipeline is also among the things that Chariot allows in a conversation with Claude.